A newly promoted deputy general counsel oversees several groups: one reviews agreements, one supports acquisitions, one tracks rule changes, and one manages the outside firms. She asks whether a single AI assistant is relevant to more than the contracts people.

Anthropic reports, in its guide "Claude for the legal industry", that legal teams are using Claude for seven kinds of work: contract review and redlining, legal research, M&A (mergers and acquisitions) diligence, privacy impact assessments, matter management, regulatory monitoring, and outside counsel oversight. Each of her groups has a match on that list. The acquisitions team maps to M&A diligence, the rule trackers to regulatory monitoring, and the people who manage outside firms to outside counsel oversight. The list is Anthropic's account of what it sees legal teams doing.